**Q: Where do the law-student plugin's flashcards get saved, and will the format cope with a big deck?**

The flashcards skill in the law-student plugin (Anthropic's claude-for-legal repository) keeps one markdown file per subject:

```
flashcards/
└── [subject]/
    └── cards.md
```

Each card carries its bucket (its progress stage) and review metadata inline, in lines such as these from the card template:

```markdown
**Bucket:** new
**Last reviewed:** —
**Next review:** [today's date]
```

On size, the skill says this format is not optimal for very large decks, meaning more than 500 cards, but is fine for typical law school deck sizes.